**Big histories going forward, big results going back**

A freight-audit firm has one session near 30,000 turns, and its agents pull bulky invoice exports from MCP servers. It's upgrading self-hosted Claude Managed Agents from 0.16.0 to 0.20.0 and may roll back.

Upgrades from 0.16.0 or earlier bring two size risks, and either can end a session permanently.

Event history takes about 140 MB per 10,000 turns, so this session holds roughly 420 MB. A session with hundreds of megabytes of events needs `limits.max_event_read_bytes` raised past its size, plus more server memory.

A stored MCP result above the old 100 KiB limit can end its session after a rollback. Setting `mcp.max_result_bytes` to `102400` keeps that limit. The firm removes the setting once it's sure of keeping 0.20.0 and its servers have enough memory for results of up to 8 MiB.